How much work does an eval runner need so that reviewers can see a Claude app's computer-use screenshots or generated plots? In the claude-api skill's workflow it only records each file in an `attachments` array, giving a `kind` and a `ref` path. The same applies to input PDFs and images, generated HTML or SVG, and any other file written by the model. Presentation is handled by prebuilt rendering in the full viewer, `build-report.mjs`, when that builder is available; the lite report only links trace files.